Finding a brand by name in QuickDesign's Spy Brands competitor ad library over MCP costs 0, ignores diacritics and tolerates prefixes and suffixes. The tool that does this stands apart in the quickdesign skill's MCP tool table, where the other nine rows are all marked "(Phase 2)" and it alone is not. Its name is `quickdesign_spy_search_brands`.